"Can we be told when Anthropic changes a client's approval?" asks the PHP developer of a museum audio-guide builder that offers Enterprise Frontier Safeguards (EFS) to museums. So far a colleague has been refreshing an admin page by hand.

An organization webhook does this. Organization webhooks exist only on Claude Platform, and an organization approved to offer EFS usually doesn't need to request access to them. The endpoint can be subscribed in either of two ways:

- In the Claude Console, choose **Program status updated**.
- With the API, list `user_profile.program_status_updated` in `enabled_events`.

In PHP and Java the field is `enabledEvents`, and in C# and Go it is `EnabledEvents`. The event arrives when a museum's status might have changed. It doesn't cover every change, so scheduled checks of each user profile stay in place.